**Which compliance activity types cover agent deployments? I'm building a filter and don't want to miss any.**

There are seven in the Claude API's compliance activity feed, which you read with `GET /v1/compliance/activities`. Together they track the lifecycle of an agent deployment on the API platform:

- `platform_agent_deployment_created`
- `platform_agent_deployment_updated`
- `platform_agent_deployment_archived`
- `platform_agent_deployment_deleted`
- `platform_agent_deployment_paused`
- `platform_agent_deployment_unpaused`
- `platform_agent_deployment_run_triggered`

The endpoint filters by type through the `activity_types[]` query parameter, which can't be combined with `exclude_activity_types[]` in the same request. Results are paginated, and a page may hold fewer than `limit` activities while more remain, so continue paging until `has_more` is `false`.